**Troubleshooting a Claude Cowork Rollout**

Each entry lists a problem that an organization's rollout team might meet when introducing Claude Cowork, followed by the Claude Academy resource that addresses it.

**Problem: The setup checklist does not show the progress you made earlier.**
The Cowork setup checklist, which helps you get the fundamentals in place before people start using Cowork, saves progress in the browser where you worked on it. Check whether you have switched browsers, and go back to the one you used before.

**Problem: Adoption is stalling inside individual departments.**
Establish a champion program. Recruit champions from the departments and equip them, so that adoption of Cowork is driven from within each team.

**Problem: Staff heard about the launch but have nowhere to continue learning.**
Share the catalog of Anthropic courses. The courses are self-paced, so colleagues can fit them into their own time. The recommended moment to send the catalog is with the launch announcement, which gives everyone a place to keep learning from the start.

**Problem: Coaches cannot say what good Cowork use looks like.**
Point them to the AI Fluency framework. Its behaviors are called the 4 Ds, which stand for Delegation, Description, Discernment, and Diligence. The framework describes fluent Cowork use so that the rollout team has something specific to coach toward.